**Beta headers, defined**

Beta headers are the Claude API's mechanism for opting a request into experimental features and new model capabilities that have not yet joined the standard API. The opt-in comes with four caveats. A beta feature may receive breaking changes, with notice. It may be deprecated or removed. Its rate limits or pricing may differ. It may also be unavailable in some regions. In HTTP, the header is named `anthropic-beta`, and the Claude SDKs fill it from their `betas` parameter.